A first-grade teacher with several Spanish-speaking students wants handouts that six-year-olds can start on their own, with small pictures that show what to do.

Anthropic's `k12-lesson-differentiation` skill asks Claude for handouts that are "warm, visual, generous, and instantly clear about what to do first." It calls for big, friendly type for young readers, a place of honor for the rule or big idea, and open room to write. A home-language gloss goes beside key words when the teacher named a language, so she should mention Spanish in her request.

Color, illustration, picture cues and emoji are welcome. The Design type, from which the lesson's canvas is created, has a "never emoji" rule, but the skill explains that this rule is about icons in polished design work. Picture cues on a child's page are fine, and they print fine.